A product owner who does not read much code asks to see one business rule in its old and new forms next to each other. The legacy file happens to have a database password written near the top.

The `modernize-transform` command of the code-modernization plugin has Claude show one representative behavior side by side:

```
diff -y --width=160 <(sed -n '<lines>p' <legacy file>) <target file>
```

The `sed` part selects the legacy lines, which `diff` sets beside the target file. Claude is told never to pick a credential-bearing range, so the lines with the password are off limits. It must also mask any credential-like literal in the transformation notes, `TRANSFORMATION_NOTES.md`. The reason is that the notes live in `modernized/` and get committed.